**Admin API key won't archive a federation rule**

Q: I assumed my Admin API key could handle every organization-level task. Can I use it to archive a federation rule?

A: No. The Claude API's Archive Federation Rule endpoint, `POST /v1/organizations/federation_rules/{federation_rule_id}/archive`, does not accept Admin API keys. It requires an OAuth access token with the `org:admin` scope, and there are two ways to get one. You can log in from the command line:

```bash
ant auth login --scope org:admin
```

Or the token can come from a workload identity federation rule, the kind of rule that mints an OAuth access token for an external OIDC identity. Send whichever token you obtain as the Bearer value in the `Authorization` header.